A held-out split and a repeated baseline are the two settings that make a `/claude-api hillclimb` result believable. This Claude API skill command searches in Claude Code for a cheaper configuration. The held-out split is a group of tasks the search never reads, and adoption is judged there, which catches changes that fit only the tasks seen. The baseline is repeated before the first change so that the adoption gate has a noise bar. Identical runs differed by several tasks in Anthropic's measurements.